Film festival programmers want the documentary entries pulled out of a rival festival's very long online catalog. The developer, working in the Anthropic Python SDK, has blocked out a day to wire up a sandbox so that Claude can trim the page with code.

That day is unnecessary. The web fetch tool's dynamic filtering has Claude write and run the trimming code, and it runs on the code execution tool, which the API enables automatically for the request. One entry in `tools` is enough:

```python
import anthropic

client = anthropic.Anthropic()

response = client.messages.create(
    model="claude-opus-5-6",
    max_tokens=4096,
    messages=[
        {
            "role": "user",
            "content": "Fetch https://example.com/catalog and list the documentaries.",
        }
    ],
    tools=[{"type": "web_fetch_20260318", "name": "web_fetch"}],
)
print(response)
```

Any version from `web_fetch_20260209` on enables dynamic filtering, with Claude 4.6 and later models or Claude Mythos Preview. Azure-hosted Microsoft Foundry deployments support only the basic `web_fetch_20250910`.